**Q: My background session wants permission to run a command. I typed "yes, go ahead" in the peek panel and it's still waiting. Shouldn't a reply count as approval?**

It doesn't. In Claude Code's agent view (`claude agents`, research preview), the peek panel that opens with `Space` lets you answer questions Claude asks, but a reply there doesn't answer a permission prompt. The same holds for other dialogs, such as a sandbox prompt or an MCP server's request for input.

To respond to the dialog, attach to the session, which means entering its full interactive conversation. Make sure the reply input is empty, press `→`, and then answer the prompt in the session itself.